One call, one result: that rule explains why a long job can't stream "halfway done" back to the agent. In Claude Managed Agents with async tools (beta, header `managed-agents-2026-04-01`), an interim update travels as a separate message from the client. Keep the reader in mind when writing it, because the primary thread receives the update even if a subagent started the work. The limit applies to any custom tool while it runs.